**`allowRead` in `SandboxFilesystemConfig`**

`allowRead` re-opens paths for reading inside a path that `denyRead` has blocked. Both are optional `string[]` lists of file path patterns on `SandboxFilesystemConfig`, the type of `sandbox.filesystem` in the TypeScript Agent SDK, and `allowRead` defaults to `[]`. Placement matters: if you set `denyRead` in the `sandbox` option of `query()`, set `allowRead` in that same option.

```typescript
sandbox: {
  enabled: true,
  filesystem: {
    denyRead: ["/home/dev/archive"],
    allowRead: ["/home/dev/archive/current"]
  }
}
```